**Timeline: a version saved in claude.ai waits for its scan**

The setting is a Claude Enterprise organization with content scanning on and an unpinned, organization-owned plugin. A PHP job reads the plugin through the Plugins API.

**09:00.** Members are served version A.

**09:10.** An administrator saves version B in claude.ai. A version from claude.ai or from a Git synchronization either waits for its content scan or is served at once. This one waits: B is stored and members stay on A.

**09:11.** The PHP job fetches the plugin and reports no change. It compares `updatedAt` and `contentScan`, the PHP and Java names for `updated_at` and `content_scan` (C# and Go use `UpdatedAt` and `ContentScan`). Neither is dependable here. Storing a waiting version might leave the timestamp untouched, and the plugin's scan field does not describe B.

**09:15.** The job is changed to request the version itself, normally the newest, with `GET /v1/organizations/plugins/{plugin_id}/versions/{version}`, and it now sees B's own scan.

**Other starting points**

- *B uploaded through the Plugins API:* normally served at once. Any version served at once can leave members without the plugin during the scan and after a failed scan.
- *B published into the plugin by a member or an administrator:* served and pinned when the publish goes through. The pin shows in `served_version_pinned`, which is `servedVersionPinned` in PHP and Java and `ServedVersionPinned` in C# and Go.
- *The plugin already pinned:* a version saved in claude.ai can wait too.
- *The plugin owned by a member:* a claude.ai save or a Git synchronization can wait in the same way.